# How to run `/ship` against a self-hosted GitLab or Bitbucket server

Claude Code's `/ship` opens a pull request (a merge request on GitLab), reviews it, and starts a watch, the ongoing work on failing checks, conflicts, and comments. `/steward` skips the review on an open one. For these hosts you need Claude Code v2.1.348 or later and git 2.38 or later, and you run the commands in your local clone.

**1. Connect the server.** Give either command your repository's web address:

```
/ship https://gitlab.example.com/team/app
```

**2. Answer the question about your sign-in.** Claude Code works through the server's web API and sends it a credential. For a self-hosted server, it asks you first. This differs from the public destinations, gitlab.com, api.bitbucket.org, and dev.azure.com, where it doesn't ask.

**3. Know where the credential is stored.** Git's sign-in sits in your git credential helper, and if that helper is `store`, the sign-in is on disk without encryption. A token that you paste into a sign-in dialog goes somewhere else: the macOS Keychain, or alongside your Claude login.

**4. Name the base branch when you need to.** Pass a remote and branch:

```
/ship origin/develop
```

Type this from a branch other than the repository's default branch. The argument works on GitLab, Bitbucket, and Azure DevOps, with `/steward` as well as `/ship`. When you restart a watch with `/steward`, include the base branch again, as in `/steward origin/develop`.

Start a watch only where you trust everyone who can merge to the base branch or push to your branch, because any of them can run programs on your computer with your credentials.